**Is the Anthropic SDK required to tie Claude API spans to a trace?**

*I was told trace linking only works through `@anthropic-ai/sdk`. Our TypeScript code uses its own HTTP client for the Claude API. Are we out of luck?*

You can link them without the SDK. With raw HTTP or any other client, write the active OpenTelemetry span's trace context into the request headers yourself. `W3CTraceContextPropagator` comes from `@opentelemetry/core`, and `context` and `defaultTextMapSetter` come from `@opentelemetry/api`:

```typescript
import { context, defaultTextMapSetter } from "@opentelemetry/api";
import { W3CTraceContextPropagator } from "@opentelemetry/core";

new W3CTraceContextPropagator().inject(context.active(), headers, defaultTextMapSetter);
```

In this line, `headers` holds the headers of your outgoing Claude API request. Run the injection while your own span is the active one, then send the request with those headers.